**Commit history, annotated: swapping clients in Python, C#, PHP, and Ruby**

This repository moved from Claude Models on Google Cloud (Google managed) to Claude Models on Google Cloud (Anthropic managed). Account setup was finished in full before the first commit. A repository whose workloads rely on a zero data retention (ZDR) arrangement would also review data retention terms before moving them.

**Commit 1, "grant access."** Each calling identity receives the IAM role `roles/claude.user`.

**Commit 2, "configure environment."** The project and the workspace ID become environment variables in every deployment.

**Commit 3, "add dependencies."** Each language installs the SDK package that contains the Anthropic managed client.

**Commit 4, "Python client."** The old code passed the project as an argument and chose the global endpoint through `region`:

```python
from anthropic import AnthropicVertex

project_id = "MY_PROJECT_ID"
region = "global"

client = AnthropicVertex(project_id=project_id, region=region)
```

Its replacement takes no arguments here, because it reads the project and workspace ID from the variables set in commit 2:

```python
from anthropic import AnthropicGoogleCloud

client = AnthropicGoogleCloud()
```

**Commit 5, "remaining clients."** The import and the client creation change in three more languages:

- The C# worker drops `AnthropicVertexClient` and creates `AnthropicGoogleCloudClient`.
- The PHP site replaces `Anthropic\Vertex\Client` with `Anthropic\GoogleCloud\Client`.
- The Ruby job trades `Anthropic::VertexClient` for `Anthropic::GoogleCloudClient`.

The client commits come last because they depend on the role, the variables, and the packages being in place.